**The `request_counts` object**

`request_counts` is an object on every Message Batch in the Claude Message Batches API. It counts the requests that are still processing and the requests that have each result type. Its five fields are `processing`, `succeeded`, `errored`, `canceled` and `expired`. A newly created batch of two requests shows this value:

```json
"request_counts": {
  "processing": 2,
  "succeeded": 0,
  "errored": 0,
  "canceled": 0,
  "expired": 0
}
```